**If I delete `~/.claude-science/` on a researcher's machine, what exactly breaks? Their data directory is on another path.**

That folder (`%USERPROFILE%\.claude-science\` on Windows) is the default data folder of the now-closed Claude Science desktop app, and wiping it has effects even with a separate data directory. The member gets signed out, and their environments are deleted. Any work stored in the folder goes too, which includes work created before the other data directory was set. On Windows and Linux there's a further consequence: sign-ins for custom connectors, along with the keys and tokens saved under **Settings > Credentials**, become unreadable, wherever the data directory is located. Have the member add their work to Claude at claude.ai/move-claude-science before you delete anything.